A board game publisher runs a rules helper that sends the same long rulebook with every player question. The developer notices that most of the bill pays for that repeated text.

Prompt caching addresses this: content is written to a cache and later read back at a lower price. On Claude Sonnet 5.6 the rates per million tokens (MTok) are:

| Operation | Price |
| :---- | :---- |
| 5-minute cache write | $2.50 / MTok |
| 1-hour cache write | $4 / MTok |
| Cache read | $0.10 / MTok |

Both writes cost more than the model's base input price of $2 / MTok, while a read costs 5% of it. With a 100,000-token rulebook, plain input is $0.20, a 5-minute write is $0.25, a 1-hour write is $0.40, and each read is $0.01. These figures are specific to Claude Sonnet 5.6, since cache read pricing differs by model.